**Did the original MCP tasks design need a capability flag like tools and resources do?**

No. SEP-1686 (Tasks), a Model Context Protocol proposal created 2025-10-20, deliberately left tasks out of capability negotiation, even though tools, resources and prompts use it. A task lets a client send a request now and fetch its result later. The authors had two aims: graceful degradation when a server lacks task support, and flexibility that can differ from one request to the next.

SEP-1686 now has Final status and is kept as a historical record of the experimental tasks feature in the `2025-11-25` specification. Later protocol changes aren't reflected in it, and the draft specification moves tasks into the `io.modelcontextprotocol/tasks` extension (SEP-2663), so check the current specification for authoritative requirements.